**Q: I'm the admin for our Claude Enterprise organization and people are eager to try Claude Design. What should I do before I announce it to everyone?**

Have an experienced designer set up your organization's design system. That is the single most important step before a Claude Design rollout on Team and Enterprise plans. A design system holds your brand, typography, color palette, and component patterns, and once it's in place, every project your team creates automatically reflects them.

People who start earlier still get working results. Their designs will be functional but generic, and they won't reflect your brand. The order to follow is design system setup first and broader access second.